**The SDK tool runner's repeating cycle**

The tool runner is a beta helper in Anthropic's SDKs that automates tool use, the exchange in which Claude requests a tool and receives its result. It is an iterable, and the items it yields are Claude's messages. Every pass works the same way. The runner looks at Claude's message for a tool use request. If it finds one, it executes that tool and returns the result to Claude with no action from you. It then yields the next message that Claude produces. Your own code is reduced to a loop over the runner.